**Claude in Excel: what it is**

Claude in Excel, which also goes by the name Claude for Excel, is a product from Anthropic for working with Claude on Excel workbooks. A user has to install it before using it. Both names refer to the same product, so a reader who meets "Claude for Excel" in one place and "Claude in Excel" in another is looking at one thing. Once installed, it gives Claude an understanding of the whole workbook, including nested formulas and dependencies between tabs.